**`anthropic-storage-us.iam.gserviceaccount.com` accounts in EFS**

`@anthropic-storage-us.iam.gserviceaccount.com` is the address ending shared by the seven Anthropic service accounts used for customer-owned storage on Google Cloud in Enterprise Frontier Safeguards (EFS, beta). When domain-restricted sharing, which allows IAM grants only to your organization's members, is on, allow each of these:

```
anthropic-efs-ingest@anthropic-storage-us.iam.gserviceaccount.com
anthropic-efs-read@anthropic-storage-us.iam.gserviceaccount.com
anthropic-efs-maintenance@anthropic-storage-us.iam.gserviceaccount.com
anthropic-efs-media-erasure@anthropic-storage-us.iam.gserviceaccount.com
anthropic-efs-verify@anthropic-storage-us.iam.gserviceaccount.com
anthropic-efs-transcripts@anthropic-storage-us.iam.gserviceaccount.com
anthropic-efs-review@anthropic-storage-us.iam.gserviceaccount.com
```

An eighth account is required too: your project's Cloud Storage service agent, `service-<project number>@gs-project-accounts.iam.gserviceaccount.com`, which uses the bucket's key.